Sentiment is the leading indicator in the growth-pulse skill of Anthropic's Small Business plugin, on the reasoning that it moves before revenue does. The skill draws it from four places. Web research supplies recent Google, Yelp and industry-site reviews. PayPal and Stripe supply dispute and chargeback counts and reasons. Gmail or Microsoft 365 supplies inbound complaints, cancellation requests and refund asks. HubSpot supplies ticket volume and themes, if support runs through the CRM.